A Claude Code cloud scheduled task, formerly called a routine, is a saved configuration of a prompt, one or more repositories, and connectors that runs automatically in the cloud. It can be created in three places: on the web at claude.ai/code/routines, in the Desktop app, or in the CLI with `/schedule`. A task made in any one of them shows up in all three. The feature is in research preview, including on Enterprise plans, and is available on Pro, Max, Ultra, Team, and Enterprise plans.